**I figured I could start a conversation on the 5-minute cache and upgrade it to 1 hour for free once it gets long. Right?**

No, the switch costs one full rewrite. Anthropic tested this on the Claude Messages API with Claude Fable 5.1, Claude Opus 5.5, Claude Sonnet 5.5 and Claude Haiku 5.5, using no tools, adaptive thinking and `high` effort. In a conversation cached at 5 minutes, the first 1-hour request that added a turn read nothing from the prompt cache and wrote the whole prompt at the 1-hour price, in 55 of 55 trials. The following 1-hour request read everything (36 of 36). A system prompt that had been cached at 1 hour from the first request was still read after the switch (12 of 12).